A team lead keeps all settings in one shared Secret and loads it into every pod, agent sandboxes included. That Secret also holds the key used to poll the work queue.

Only `cma-dispatcher` should ever hold a CMA environment's key, and on the direct path (`-claim-mode direct`) its preflight enforces this. The check fails if any container carries the environment key as an env of that name, a valueFrom, an envFrom, or a mounted Secret or ConfigMap. Restricting access does not hide it: a Secret or ConfigMap that the check cannot read counts as carrying the key. He needs to keep the key out of anything that sandboxes load.

The check also fails when a container reads a `kubernetes.io/service-account-token` Secret by mount, envFrom or env valueFrom, and an unreadable Secret counts as one. Only `fetch` may set `CMA_DISPATCHER_URL`, `CMA_SA_TOKEN_FILE` or `CMA_CA_FILE`.